Stage, spotlight and audience states can all be driven by event callbacks in an interactive demo room that a host controls. That design is one of the Unity scenarios for the Zoom Video SDK set out in the partner-built Zoom plugin for Claude, whose video-sdk skill is stored in the GitHub repository anthropics/knowledge-work-plugins. The plugin gives it the title "Product demo theaters".